**The HIPAA configuration and skill settings**

The HIPAA configuration for Claude Code (local mode) and Cowork (local mode) is applied by the Primary Owner of a Claude organization, and it changes three things about skills. Skills turns off and stays off until an Owner turns it on. User-created skills turns off, so members can't create skills until an Owner turns that on too. Both toggles are in the "Policy" tab of Organization settings > Plugins & skills. Finally, members can't share skills with a group, and no setting turns that on.